The volatile segment, in Anthropic's commerce agents guide, is any part of a request that changes within a session, such as the current time or the current page. It belongs at the very end of the request. The guide gives two placements: a tagged block in the newest user turn or, on models that support mid-conversation system messages, a system-role message appended to the messages array. The most common mistake the authors see is a timestamp or the current page at the top of the system prompt, which silently breaks the prompt cache on every request.